**Q: Which patient groups does Anthropic's clinical-trial-protocol skill suggest analyzing separately, and can those results prove a drug works in one of them?**

They are not meant as proof. In the skill, part of the anthropics/healthcare repository, subgroup analyses (protocol Section 9.4.7) explore whether the treatment effect is consistent across participant subgroups, and they are hypothesis-generating, not confirmatory.

The pre-specified subgroups it lists are:

1. age, <65 years vs ≥65 years
2. sex
3. race/ethnicity, with categories based on enrollment
4. baseline disease severity
5. disease-specific groups, such as biomarker status, disease stage or prior treatment

The template also leaves a slot for additional pre-specified subgroups relevant to the intervention and indication.